Recording what the translation step cost takes one timestamped line in the Claude Code Migration Kit. The kit's example of a valid row is:

```
3	2026-06-11T14:02Z	21	2035336	35	claude-sonnet-4-6
```

The tab-separated fields match the header columns `step`, `timestamp`, `wall_clock_min`, `tokens`, `subagents` and `model`. Step number and values vary, but the format doesn't: `key=` prefixes are not allowed, and an unavailable value is written as `unknown`. `prompts/04-translation-kickoff.md` has Claude append the line to `migration/cost-log.tsv`, creating that file with its header when none exists.